If you search the Claude Console's **Logs** page for requests from an agent session and find nothing, the product that ran the session may be the reason. One Claude Platform feature both stays off that page and ignores user profile IDs, the `uprof_` identifiers that tie ordinary Claude API requests to an end customer. That feature is Claude Managed Agents.